Every month, an IT coordinator at a language school copies the names of everyone in the school's Anthropic organization into a spreadsheet by hand, then looks up or corrects individual people one at a time. She knows some Python and wants a script to do it.

The resource she needs in the Anthropic Python SDK is `client.organization.users`. For the roster, `list(**params)` sends GET /v1/organizations/users and returns `SyncPage[OrganizationUser]`. For one person, `retrieve(user_id)` sends GET /v1/organizations/users/{user_id}. A change goes through `update(user_id, **params)`, which is a POST to that same per-user path. Both `retrieve` and `update` return an `OrganizationUser`, the type that the list also contains.

```python
# client is the SDK client; params holds the request's parameters
roster = client.organization.users.list()
user = client.organization.users.retrieve(user_id)
user = client.organization.users.update(user_id, **params)
```